To tell Claude which job was cut short, what it had produced, and that its result isn't known, an application writes one piece of text. An identifier such as the job ID leads, output that Claude hasn't yet received follows, and a fixed closing comes last:

```text
This tool call was stopped before it finished. Its outcome is unknown.
```

That text is the `content` of the `failed` `tool_result` used with async tools on the Claude Messages API, when a call that was answered as `running` has to end before its work completes.